**A new job and an old credential**

Two weeks into a new job, Viktor opens Claude Code on his personal machine and is told that an organization is disabled. His current team's account works for everyone else.

Claude Code's "This organization has been disabled" error means the API rejected the request because the credential that Claude Code sent belongs to a disabled organization. How the message starts tells him which credential to check:

* `Your ANTHROPIC_API_KEY belongs to a disabled organization`: check the `ANTHROPIC_API_KEY` variable for an old key, such as one from a previous employer or project.
* `API Error: 400`: check the other credentials, such as the saved login or a key from `apiKeyHelper`, the setting that names a command Claude Code runs to obtain a key.

Viktor's message begins with `Your ANTHROPIC_API_KEY`, so he inspects that variable and finds the key from his former employer.